**Q: Higher effort on Claude always means a better eval score, doesn't it? My high-effort run came in below low and I assume something broke.**

Nothing necessarily broke. Quality along the effort axis is only weakly monotone. In one measured Claude model family, the high notch scored below low on single-run screens. The difference was a tie within the measured noise band of about ±6, and high effort cost 1.7× the tokens. For this reason the staircase walk, a cost search through a grid of model tiers and effort notches, never leans on quality improving with effort. Compare your gap with your own eval's noise, estimated from repeated baseline runs, before reading it as a real difference.